**Adding a house rule after the chat has started**

*I'm making a code review bot in C#. Partway through, a settings toggle should tell Claude to include type annotations from then on. I was going to glue that text onto the user's message. Is there a proper type for it?*

There is: `SystemMessageParam`. The Anthropic C# SDK lets you add a system instruction mid-conversation as its own entry in `Messages`. With `messages` as your `List<MessageParam>` history, it looks like this:

```csharp
messages.Add(new UserMessageParam { Content = "Now review the calling code." });
messages.Add(new SystemMessageParam { Content = "From now on, include type annotations." });
```

Position matters. The system entry goes right after a user message, and it is either the last entry in the list or is followed by an assistant turn. Leave the top-level `System` value as it was. On the beta path, use `BetaSystemMessageParam`.